A credit analyst reads dense rows of figures all day and wants tables where her eye can follow a line across the page. She checks how the S&P Global plugin's tear-sheet skill, found in anthropics/financial-services, draws them.

Tables from its `createTable` function span 100% of the width. Body rows alternate between white and light gray F2F2F2, with odd-indexed rows shaded, so the first body row (index 0) is white and the second is gray:

```javascript
const fill = rowIdx % 2 === 1 ? COLORS.TABLE_ALT_ROW : "FFFFFF";
const cellMargins = { top: 40, bottom: 40, left: 80, right: 80 };
```

The fill uses `ShadingType.CLEAR`, since the skill notes that SOLID causes black backgrounds. Every cell has single, size-1 borders in CCCCCC on all four sides, and its padding is 40 top and bottom and 80 left and right.